# Questions from organization owners about Config in Claude for Government

**Does my Config page list fewer settings than the tenant's?**
No. **Settings > Config** in the admin portal shows the same list at the tenant and organization levels, and nearly all settings can be set at either.

**Why can I see Compliance API but not edit it?**
**Compliance API** is one of the settings that only a tenant administrator can set. **Let organizations manage their own seat tiers** is another. Both show up on your page and are always read-only there.

**Can I look at another organization's Config page?**
Organization owners see only their own organization.

**Can a tenant administrator change things on my page?**
Yes. Tenant administrators can open any organization's Config page and act on behalf of that organization.

**How do I find out where a value came from?**
Each setting is resolved through a chain: the Anthropic default, the tenant, tenant-wide group settings, the organization, and organization group settings. Select **Compare config across levels** on the Config page to view every setting side by side along that whole chain. Selecting a row shows how its final value was reached.

**Can I check what one particular member gets?**
Above the comparison table is a search box. Enter the person's name, and the table shows the settings that apply to them.

**How do I go back to the inherited value?**
Expand the setting, select **Reset to default**, and save. Only your organization's value is removed.